**Q: I trimmed my MCP server's tool descriptions to 2,048 characters because Claude Code cuts them off there. Do I still need to?**

The default limit has doubled. Claude Code 2.1.296, from October 9, 2026, raised it from 2,048 to 4,096 characters. The new figure applies to two things from an MCP (Model Context Protocol) server: the tool descriptions sent up front, and the server's instructions.

An exception followed in version 2.1.299 (October 14, 2026): tool descriptions and server instructions from Anthropic's first-party MCP servers at `api.anthropic.com` were changed to reach Claude in full instead of being cut at 4,096 characters. For your own server, plan around the 4,096-character default.